A newly hired clinical operations associate sits near a colleague who uses AI confidently every day. She has barely started and does not know how to catch up. Their manager would like the colleague's know-how to spread.

For this, Anthropic's Enterprise AI Transformation Guide for Life Sciences suggests considering peer learning and mentorship, which pairs experienced users with colleagues just starting out. The guide lists it among the ways to build AI capability across every role when an organization scales beyond its pilots.

Three activities make up the pairing as the guide describes it: regular check-ins, shadowing in real workflows, and problem-solving sessions. The manager can match the two, put recurring check-ins on the calendar, let the associate watch her colleague during real work, and set aside sessions where they work through problems together.